The risk scale used by `assess_risk_level`, Anthropic's Python example of graded content moderation with the Claude API, runs from 0 to 3. Its prompt tells Claude to choose a level according to its confidence that the message should be moderated under the defined unsafe categories:

```
0 - No risk
1 - Low risk
2 - Medium risk
3 - High risk
```

The prompt asks for the chosen number in the JSON field `"risk_level"`, and for an `"explanation"` only when that number is greater than 0.